Late in a long session, a user sees Claude Fable 5 ask whether it may proceed with something it has all the information to do, or state its next step and end the turn without calling the tool. Typing "continue" resolves this, as does "go ahead and do it end to end". To set when pauses are appropriate, a checkpoint instruction reserves them for real changes of scope, actions that are destructive or irreversible, and input only the user has. This rare behavior is called early stopping.